**I'm new to Vaadin and want my app to use different colors and fonts. Does the Vaadin Skills plugin for Claude have something for that?**

It does. The skill you want is aura-theme, one of the skills in the Vaadin Skills plugin on the Claude marketplace. It generates and customizes CSS configurations for the Vaadin Aura theme. Its description says to use it when someone wants to create a new theme, adjust visual styles, customize a design system, pick colors or change typography. Your request falls under the last two of those. The same skill applies if you later decide to create a new theme from scratch.